A user with no existing examples to start from can still produce a synthetic dataset by describing it in plain language to Claude. The request might read "Generate 1,000 customer service examples with Invent", a prompt shown in the Claude marketplace listing. No seed data is required. The feature that handles such requests is Invent, part of the Adaption plugin, which connects Claude to an Adaption account.